Running a shutdown script from her laptop, a developer of a translation service hits a missing-variable error for the job's ID. She tries to look the ID up with her organization's key, and that request is rejected too.

Both results are expected in self-hosted Claude Managed Agents (beta). Stopping a session needs the ID of its work item, the session's entry in the environment's queue. `ANTHROPIC_WORK_ID` isn't set automatically in operations tooling outside the worker host, so she must set it to the target item's ID herself. The ID comes from the List Work Items endpoint, which rejects the organization API key and takes the environment key in this header:

```
Authorization: Bearer $ANTHROPIC_ENVIRONMENT_KEY
```

With the ID in hand, she can call `POST /v1/environments/{environment_id}/work/{work_id}/stop`, where the organization API key is accepted and is the recommended credential from outside the worker host.